The cosign verification result decides whether a Claude Enterprise MCP tunnel release may be deployed. Three artifacts are checked: the Helm chart, the `tunnel-gateway` image and the `tunnel-client` image. If all three pass, deploy by the digests that were verified. To use a private registry, copy the release to it. If fewer than three pass, don't deploy the release, and look for the fix to the verification failure.